Claude Code's worktree creation defaults settle three things about each new git worktree, which is a separate working directory on its own branch. The location is under `.claude/worktrees/`. The starting point is the repository's default branch. The contents are tracked files only, so an untracked file such as `.env` isn't checked out. These defaults cover most sessions, and each can be changed: a `WorktreeCreate` hook can place worktrees elsewhere, the `worktree.baseRef` setting selects the base, and a `.worktreeinclude` file copies gitignored files.